**Q: I spotted "Send fax" under two different Zoom scopes. It looks like the user and admin phone scopes overlap on purpose-built user APIs. Am I reading the list right?**

You are. The classic scopes reference in the Zoom plugin's `oauth` skill (`anthropics/knowledge-work-plugins`) lists many user-level Zoom Phone APIs under both `phone:write` and `phone:write:admin`. Besides "Send fax", the shared entries include "Unassign a phone number", "Update a user's profile", "Assign calling plan to a user", "Delete a voicemail", "Delete a call recording" and "Add an extension's inbound block rule". The scope descriptions differ, though: `phone:write` is "View and manage your phone information", while `phone:write:admin` is "View and manage all users' phone information".